A crossword publisher generates clues with Claude through the Anthropic Python SDK. The editor of the internal tooling wants an audit view listing the HTTP headers that came back with each batch, but the developer's variable holds only the clue text and related message fields.

The SDK offers the same call in two forms. `client.messages.create(...)` returns the parsed `Message` object, which suits code that only needs Claude's reply. `client.messages.with_raw_response.create(...)` returns a raw response, and that object gives access to the headers and other response metadata. The audit view needs the second form.

```python
raw = client.messages.with_raw_response.create(
    model="claude-opus-5-6",
    max_tokens=1024,
    messages=[{"role": "user", "content": "Write a crossword clue for OTTER."}],
)
print(raw.headers.get("request-id"))
```

Jobs that never look at headers can stay on plain `messages.create()`.